**The `helpers/` folder in the Zoom Video SDK for Linux**

`helpers/` is the folder where the Zoom Video SDK for Linux keeps its helper headers. Most of the ones listed as essential by the Zoom plugin in Anthropic's knowledge-work-plugins repository are named `zoom_video_sdk_<feature>_helper_interface.h`. Ten feature parts follow that pattern: `user`, `audio`, `video`, `share`, `chat`, `recording`, `livestream`, `livetranscription`, `phone` and `video_source`. The include path carries the folder name in front of the file name.

```cpp
#include "helpers/zoom_video_sdk_audio_helper_interface.h"
#include "helpers/zoom_video_sdk_video_source_helper_interface.h"
```